**Citations: the seven supported platforms**

Platform coverage for citations, Claude's feature for returning the document passages behind its claims, spans seven offerings:

1. Claude API
2. Amazon Bedrock
3. Amazon Bedrock (bedrock-runtime)
4. Claude Platform on AWS
5. Claude Models on Google Cloud (Anthropic managed)
6. Claude Models on Google Cloud (Google managed)
7. Microsoft Foundry

On each one the feature is used through the Messages API, works with all models, and has stable status. Managed Agents does not support it.